The memory-export prompt that Anthropic recommends for moving to Claude lists the categories the previous AI service should cover. They are instructions about how to respond (tone, format, style, "always do X", "never do Y"); personal details such as name, location, job, family, and interests; projects, goals, and recurring topics; tools, languages, and frameworks; preferences and corrections to its behavior; and any other stored context. A person can customize the prompt to exclude sensitive information before importing the result into Claude.